**Putting a number on one source of lost reasoning**

How much damage does a single cause do, for example a tool list that grows when a plugin connects? On Claude API models with preserved thinking, such as Sonnet 5.5+, the answer is a sum over replayed conversations. If three conversations show that pattern in the diagnosis of their first break, and they lost 9, 4 and 2 thinking blocks, the cause scores 15. Conversations whose first break carried another pattern stay out of this total. The field being added is `distinct_dropped_blocks`, which the replay probe reports for each conversation alongside the diagnosis.